**Q: What arguments does the channel-creation call for Claude Tag expect, and will sending it twice wipe everything?**

In the Python SDK, `slack_channels.create` from the Claude Tag API (beta, Claude Enterprise only) accepts a `slack` object and a `settings` object. Inside `slack`, put `workspace_id` and `channel_id`; you'll find the channel ID in the channel's details in Slack.

```python
import anthropic

client = anthropic.Anthropic()

channel = client.beta.organization.claude_tag.slack_channels.create(
    slack={"workspace_id": "T01ABCD2EFG", "channel_id": "C05HJKL6MNP"},
    settings={"instructions": "Answer in the language of the question."},
)
```

The call returns the channel. A repeat doesn't wipe everything, but be careful: on a channel that's already set up, each setting in your request replaces the stored one, and settings you left out are kept. The call above would overwrite existing instructions.